Two is the maximum number of clarifying questions a teacher should get when asking Claude for a new lesson plan. Which questions make the cut depends on a priority ranking kept in a reference file for the lesson's subject (math, ELA, science or social studies), and Claude is to read that file before asking anything. Details left unasked are filled in from the same file's defaults, with no comment. These instructions make up Step 1, named Clarify, of the `k12-lesson-plan-creation` skill that Anthropic publishes in its anthropics/k12-teacher-skills repository on GitHub.